The engineer who maintains a brokerage's employee exit runbook has a single step for Claude Enterprise access: disable the person's company login. A tester notices that Claude is still open and usable in a browser tab afterward.

Disabling the account in the identity provider might not end sessions that are already open. A lockout from a Claude Enterprise organization needs three steps, in this order:

1. Sign the person out of the identity provider.
2. Sign them out of Claude with the Admin API's sign-out operation (in beta), `POST /v1/organizations/users/{user_id}/sign_out`.
3. Remove them from the organization, or disable their identity provider account if the organization requires single sign-on.

Step 2 ends their sign-in sessions, trusted devices, and OAuth tokens for the organization. Step 3 is needed because a signed-out member can otherwise sign in again right away.